Retrying is something a self-hosted Claude Managed Agents server can do after a model call fails, and the turn can then run to completion. A client that stops listening at the first reported error may therefore miss the rest of the agent's reply. Print the error, stay in the loop over the session's event stream, and guard against a missing error object, as this Python line does:

```python
error_message = event.error.message if event.error else "unknown"
```

The event type that calls for this handling is `session.error`.